A logistics company's security team builds an internal dashboard that replays who signed off on which security control. It stores those sign-offs in its security information and event management (SIEM) system from Anthropic's Activity Feed, and an engineer notices that the history sometimes disagrees with the current results.

Both sources belong to the Compliance API, and each has a blind spot. The Activity Feed can deliver a Security posture attestation activity late. The Security posture endpoint keeps no history. Either source can therefore show a change that the other does not.

The fix is a once-a-day comparison of the attestation activities stored in the SIEM with the endpoint's current results. That comparison finds what the SIEM store lacks. A dashboard that only reports current results does not need the check.